**Q: A drug with the exact same target as ours was terminated in Phase III. That makes it a top-priority threat in asset-comps, correct?**

It doesn't. The asset-comps skill in Anthropic's anthropics/life-sciences repository ranks competitors by threat level from 1, the highest research priority, to 4. Normally a competitor that fits several levels takes the highest one its target, mechanism class or stage reaches, with the caveat that "ahead of the subject asset" applies only to programs with the same target or mechanism class.

Withdrawn, discontinued or failed programs are the exception. They are never Level 1, whatever their target or stage. Such a program sits at Level 4, or at Level 2 if its failure bears directly on the subject asset, the drug being analyzed.